A first-year analyst receives a blank company slide deck and a folder of research, and his instinct is to start pasting numbers into slide one. A colleague suggests he first read how the Pitch Agent plugin approaches the same job.

The plugin's pitch-deck skill, in Anthropic's anthropics/financial-services repository, includes a Content Mapping Reference that tells Claude to analyze a template's structure before populating it. The analysis has three steps. Step 1 is to identify all content areas on each slide. Step 2 is to note the template's conventions, since each template has its own style. Step 3 is to tell instruction areas, which say what to do, apart from output areas, where the content goes. Filling in the template begins only after this analysis.